**Finding out which hand-edited rule was dropped**

After a late-night edit of his settings, a game developer named Tomasz suspects that one of his Claude Code permission rules is broken, but he can't tell which one.

Claude Code lists a skipped malformed rule in two places: the invalid-settings dialog that appears when an interactive session starts, and the output of `claude doctor`. A malformed rule is one that doesn't have the shape `Tool` or `Tool(content)`. The message looks like this:

```text
Invalid permission rule "Bash(ls) x" was skipped: Malformed Tool(content) rule. Rules take the form Tool or Tool(content) and must end at the closing ")"; parentheses inside the content are literal
```

Tomasz runs `claude doctor`, opens the settings file listed with the message, and rewrites the rule so that it ends at its closing parenthesis: `Bash(ls *)` in place of `Bash(ls) x`. He leaves alone any parentheses inside the content, since those are literal.